A 409 `conflict_error` from the Claude API's Update a Telemetry Destination endpoint (`POST /v1/organizations/telemetry_destinations/{destination_id}`) means that another request changed the same destination while the update was running. A telemetry destination is an organization's OpenTelemetry export target. The recovery has two steps in order: read the destination again to get its current values, and then retry the update.